Event listeners in the Zoom Video SDK UI Toolkit let an app react to session events. As listed by the Zoom plugin's ui-toolkit skill, `onSessionJoined()` fires when the session is joined successfully, `onSessionClosed()` when the session has ended, `onSessionDestroyed()` when the UI Toolkit is destroyed, and `onViewTypeChange()` when the view mode changes. Separately, `on()` subscribes to Video SDK events and `off()` unsubscribes from events.

```javascript
uitoolkit.onSessionJoined(callback);
uitoolkit.onSessionClosed(callback);
```